**Will Claude Code use Bun or npm for a plugin's dependencies?**

Bun installs a cached plugin's Node.js packages when the plugin ships `bun.lock`, and npm does the job when it ships `npm-shrinkwrap.json` or `package-lock.json`. With several present, Claude Code stops at the first one it finds in the sequence `bun.lock`, `npm-shrinkwrap.json`, `package-lock.json`. A plugin holding both `bun.lock` and `package-lock.json` is therefore installed with Bun. The deciding factor is the plugin's lockfile.